Cost per classification is one of two metrics in the example evaluation that Anthropic gives for routing support tickets with Claude, and accuracy is the other. Cost is calculated from the input and output tokens of each Claude API call. Accuracy comes from comparing the predicted intent with the actual one. The pair isn't exhaustive: a team might need to assess Claude on other axes, depending on which factors it considers important.